A freelance web developer has access to a client's Azure resource in the browser but has never installed Azure's command-line tools. She wants her terminal assistant authenticated with something she can copy from a web page.

An API key does that for Claude Code on Microsoft Foundry. She goes to the resource in the Microsoft Foundry portal, opens **Endpoints and keys**, and copies **API Key**. She then sets it as an environment variable, replacing `your-azure-api-key` with the copied value. In Bash or Zsh:

```bash
export ANTHROPIC_FOUNDRY_API_KEY=your-azure-api-key
```

In PowerShell:

```powershell
$env:ANTHROPIC_FOUNDRY_API_KEY = "your-azure-api-key"
```

The key is used only if `ANTHROPIC_FOUNDRY_AUTH_TOKEN` is not set, since a bearer token takes precedence over it. The key handles authentication alone; she still enables the integration with `CLAUDE_CODE_USE_FOUNDRY=1` and identifies her resource.